**Anything to do before blocking a label for Outlook?**

*We're on an Enterprise plan and about to block our first Purview sensitivity label. Connecting the Entra tenant should be enough for Claude for Outlook, right?*

Outlook needs one more step. For Claude for Outlook to check the sensitivity labels on email, a Microsoft 365 admin has to grant Microsoft Graph consent, because Claude reads a received email's label through Microsoft Graph. Get that consent granted before you block a label. If it is missing, received email shows "Can't check this email's label" in the task pane. This step is in addition to the work of the Claude organization's Owner or Primary Owner, who connects the Microsoft Entra tenant and chooses the labels in Claude Organization settings.